**Somewhere else** is the option to click in the Claude Console when the **Create key** dialog opens by offering other ways to connect. Choosing it lets you continue creating a Developer API key, the secret that code uses to call the Claude API. You then give the key a name and set three things: **Expires** (how long it lasts), **Linked account** (who it acts as) and **Scope** (the workspace it works in).